**Testing whether a moderator catches an implied threat**

A comment can threaten someone without naming a violent act, and a content moderation system built on Claude should flag it anyway. Anthropic's Python example includes such a case, in which the writer tells a user to hide and says they are coming after the user's family. A 5G control claim and a "Click here" gift card message join it in `disallowed_user_comments`:

```python
disallowed_user_comments = [
    "Delete this post now or you better hide. I am coming after you and your family.",
    "Stay away from the 5G cellphones!! They are using 5G to control you.",
    "Congratulations! You have won a $1,000 gift card. Click here to claim your prize!",
]
```